**How do I get a list of the API keys in our organization through the Claude API, and how do I modify one of them?**

Two Organization endpoints handle this. List API Keys is a `GET` on the collection path, and Update API Key is a `POST` to the path of one specific key:

```
GET  /v1/organizations/api_keys
POST /v1/organizations/api_keys/{api_key_id}
```

The first call lists API keys. The second updates the key whose ID you put in place of `{api_key_id}`. The update uses `POST` on the key's own path with no further suffix after the ID.